Ken is the only engineer at a bicycle hire startup, and every extra step in a deployment costs him time he does not have. He needs a map and place search on the booking page, and he wants the approach that keeps both the deployment and the front-end code simple.

The Amazon Location Service plugin in the Claude plugin marketplace emphasizes best practices that address both concerns. One is using resourceless operations, and the reason its listing gives is to reduce deployment complexity. Another is using the bundled JavaScript client, which the listing recommends for simplified web integration. These two are given as examples of the practices the plugin stresses while guiding developers through Amazon Location Service. Ken gets that guidance by asking Claude to help add location features to his project, such as an interactive map for his web app.